The label "This is a beta tunnel" marks a research preview MCP tunnel in Claude Enterprise for chart 2 or earlier, which can make the tunnel client log `invalid credential`. A research preview tunnel on a release earlier than 3.0.0 can log `is below minimum supported version`. Outside that case, the version message just means moving to the latest release. For these two research preview situations, the path to follow is Upgrading from research preview.